**Q: I already ran `gcloud auth application-default login` for my SDK work. Now I want to test Claude Models on Google Cloud (Google managed) with cURL. I assume I can print a token right away?**

That depends on whether the gcloud CLI itself is logged in. The command you ran sets up Application Default Credentials, which the Anthropic SDK client uses. For cURL, you can get a token from `gcloud auth print-access-token`, and that command relies on the gcloud CLI's own login. Sign the CLI in first, with either `gcloud auth login` or `gcloud init`, and then request the token:

```bash
gcloud auth login
gcloud auth print-access-token
```

The second command prints the token for your cURL requests.